`kubectl -n mcp-tunnel delete secret tunnel-setup` removes the copy of a setup token that a Claude Enterprise MCP tunnel install stored in Kubernetes. The setup token is the credential that lets the setup component add its certificate authority (CA) to the tunnel.

```bash
kubectl -n mcp-tunnel delete secret tunnel-setup
```

The command is only the first of two cleanup actions, because it doesn't revoke anything. For the second, ask an Owner (Owner or Primary Owner) to revoke the token under **Setup tokens** on the tunnel's page in claude.ai.